**The `data` array in a Send Events response**

`data` is the array in a 200 response from Send Events, the beta Claude Managed Agents endpoint, and it lists the events that were sent to the session. In the sample response below, a `user.message` event returns with its `content` and `type`, along with an `id` and a `processed_at` timestamp that were not part of the request.

```json
{
  "data": [
    {
      "id": "sevt_011CZkZGPp1iBcp4kaQSihUm",
      "content": [
        {
          "text": "Where is my order #1234?",
          "type": "text"
        }
      ],
      "type": "user.message",
      "processed_at": "2026-03-15T10:00:00Z"
    }
  ]
}
```